`chooseRestWebhookChain`, the skill-selection function in the Zoom plugin's REST + webhooks guide (Anthropic's knowledge-work-plugins repository), lowercases the incoming query and tests it against two regular expressions. REST counts as needed on a match for `create meeting`, `update meeting`, `list users`, `rest api` or `/v2/`. Webhooks count as needed on a match for `webhook`, `event`, `meeting.started`, `participant` or `real-time update`.

```ts
const q = query.toLowerCase();
const needsRest = /create meeting|update meeting|list users|rest api|\/v2\//.test(q);
const needsWebhook = /webhook|event|meeting\.started|participant|real-time update/.test(q);
```